**Pull request comments: buttons in an internal admin panel for Claude Enterprise**

The panel under review shows each group with **Rename**, **Delete** and **Edit members** buttons, plus a global **Invite** button. It loads groups from the Admin API with the Python SDK:

```python
client = anthropic.Anthropic()

groups = client.beta.organization.rbac_groups.list(limit=20)

for group in groups:
    print(f"{group.id}: {group.name}")
```

**Comment 1: the loop drops a field that the panel needs.** This call maps to `GET /v1/organizations/rbac_groups`, and its result mixes two kinds of group. Keep `source_type`, which tells them apart:

```python
for group in groups:
    editable = group.source_type == "direct"
    print(f"{group.id}: {group.name} editable={editable}")
```

**Comment 2: disable the three buttons for `scim` groups.** A group with `source_type: "scim"` was provisioned by the identity provider, the system that manages company accounts, and that provider owns it. The Admin API will show such a group, but a rename, a deletion or a change of members returns 400. Groups marked `direct` were made in claude.ai organization settings or through the API, and all group endpoints accept them.

**Comment 3: make the Invite button optional.** When an organization's identity provider provisions users automatically, by JIT or by SCIM, invites cannot be created with `POST /v1/organizations/invites`. For those organizations the button has no working call behind it, so add a setting that hides it.

**Comment 4: state the scope in the setup notes.** Listing groups requires an Enterprise Admin API key with `read:rbac_groups`. The editing buttons use group `POST` and `DELETE` endpoints, which require `write:rbac_groups`.